**Q: Before our first launch with the memory tool, should we add housekeeping rules so Claude prunes and renames its own notes?**

Start without them. The tool description for the Claude API memory tool (`memory_20250818`), which lets Claude keep files under `/memories` across conversations, already instructs Claude to keep that directory organized. Repeating the instruction up front is unnecessary.

Look at the stored files once the agent has been running. If they are cluttered anyway, reinforce the point in your prompt with text such as:

```text
Note: when editing your memory folder, always try to keep its content up-to-date, coherent and organized. You can rename or delete files that are no longer relevant. Do not create new files unless necessary.
```